Picking an import for a cloud-hosted Claude deployment in Go comes down to naming the exact platform. On Amazon's side, Amazon Bedrock uses `bedrock`, while Claude Platform on AWS uses `aws`, whose client is in beta. Google Cloud also splits in two: the Google-managed offering of Claude Models maps to `vertex`, and the Anthropic-managed one maps to `googlecloud`, another beta client. Microsoft Foundry uses `foundry`. All five are subpackages of the Anthropic Go SDK, found under `github.com/anthropics/anthropic-sdk-go/v2`.

```go
import "github.com/anthropics/anthropic-sdk-go/v2/bedrock"
```